**Q: I'm new to protocol writing. My understanding is that Anthropic's clinical trial protocol skill always starts counting adverse events at the first dose. Is that right?**

Not always. The skill's Step 4 guidance allows two starting points for adverse event (AE) collection: the time of informed consent, or the first dose of the study intervention. It does not pick one for every study, and the protocol has to specify which applies.

The guidance also covers the gap between those two moments. An AE that occurs after a participant has consented but before the first dose is called a pre-treatment AE, and it is captured as a baseline condition, meaning it goes into the medical history.